To halt a running agent in Claude Managed Agents (beta), send `user.interrupt`, and keep in mind that this event does not bring any workflow run to an end. Handing the agent text, images or documents as a user message calls for a different event, `user.message`. When the aim is to give the agent a result to pursue, an outcome, the matching event type is `user.define_outcome`.